**Q: I figured the Claude API and claude.ai had identical image limits back in mid-2024. Was that so?**

They differed in both size and count, according to the evaluation in the Claude Cookbook guide "Retrieval augmented generation", published July 2, 2024. At that time:

- **Claude API:** 5MB per image, and up to 20 images per request.
- **claude.ai:** 10MB per image, and up to 5 images per turn.

So claude.ai accepted larger individual files, while the API accepted more images at once. A 7MB image, for instance, fit the claude.ai limit but exceeded the API's. These figures describe the limits as they stood when that guide was written.